**Does the Anthropic Go SDK have a separate block constructor for each document format? My app takes uploaded PDFs, links to PDFs and pasted text.**

One helper covers all three inputs. `anthropic.NewDocumentBlock` is generic and accepts any source type, so the only thing that varies is the source struct, which says where the document's content comes from:

```go
// Uploaded PDF, base64-encoded
anthropic.NewDocumentBlock(anthropic.Base64PDFSourceParam{Data: b64})

// PDF by URL
anthropic.NewDocumentBlock(anthropic.URLPDFSourceParam{URL: "https://..."})

// Plain text
anthropic.NewDocumentBlock(anthropic.PlainTextSourceParam{Data: "..."})
```

For uploads, `b64` comes from `base64.StdEncoding.EncodeToString(pdfBytes)`. `MediaType` and `Type` are auto-set, so you don't fill them in. Whichever variant you build, pass the resulting block to `anthropic.NewUserMessage` to include it in a Claude API request.